An operations manager at a logistics firm notices that when their automated report-writing agent misreads one number early, every later table carries the same error. He asks the developer whether the agent can catch this itself. Anthropic's article "Building agents with the Claude Agent SDK" describes an agent loop of three steps that repeat: gather context, take action, verify work. The Claude Agent SDK finishes that loop by evaluating its work. Anthropic says agents that can check and improve their own output are "fundamentally more reliable" and gives three reasons. They catch mistakes before those mistakes compound, they self-correct when they drift, and they get better as they iterate. For the report agent, the developer's task is to add a verification step after each action, so the misread number is checked before later tables are built on it.